**Q: A colleague told me the Twilio plugin for Claude Code also helps with login codes and with the registration steps for phone numbers. Is that accurate?**

That matches what the plugin's listing on the Claude plugin marketplace says. For login codes, the listing states that developers can verify users with OTP, meaning one-time passcodes. For registration, it names two processes that the plugin helps developers get through: A2P 10DLC registration (A2P stands for application-to-person messaging, and 10DLC for ten-digit long code) and toll-free registration. These sit alongside the messaging and calling features in the same Twilio plugin, so verification and registration work can be done from Claude Code with that one plugin.